**Q: What should my tool loop do with a call to `javascript_exec` when I've disabled it?**

Return an error `tool_result` and don't run it. Suppose your Claude Messages API request declares the browser use client toolset like this:

```json
{
  "type": "browser_toolset_20260801",
  "configs": {
    "javascript_exec": { "enabled": false }
  }
}
```

A member tool disabled in `configs` is removed from the tools Claude receives. Your handler should still cover the case where a `tool_use` block names that member anyway. Since your application runs every call in a client toolset, keep a check for disabled members and answer such calls with the error result. The computer use toolset, `computer_toolset_20260801`, follows the same rule.